**What's the command to point the preserved thinking script at source code, and how much should I trust its output?**

```text
python3 shared/preserved-thinking-migration/prefix_diff.py --scan path/to/repo
```

It prints `file:line` locations grouped by cause, each marking code that might edit content already sent to the Claude API. On models with preserved thinking, such as Claude Sonnet 5.5, an edit to an earlier turn invalidates every `thinking` block after it.

Treat the output as a reading list. The matches come from regular expressions, so each is a lead and nothing more. Open the line, read it, and confirm it in one of two ways before reporting it as a finding: with the pair diff (the same script comparing consecutive captured requests) or with the API's own response.